Consumer or commercial: which accounts the dictation rules cover

The type of product determines which privacy description applies. Commercial products, for example Claude for Work and the Anthropic API, have their own documentation. Consumer products, for example Claude Free, Pro and Max, along with Claude Code when used from accounts on those plans, fall under three stated practices: audio is deleted once transcribed, chat text is kept according to Anthropic's retention periods, and voice is excluded from model training. Those practices describe dictation, the feature for speaking a prompt in the Claude mobile apps.